Pulling changed memories from the store onto disk and pushing the agent's changed files back up happen together on a self-hosted Claude Managed Agents worker (beta). What sets this off is sandbox activity, not a clock. A custom tool served from your sandbox qualifies just as `bash` and `read` do, and it need not involve any memory file. Once such a call is done, the worker compares the time since its previous sync with the sync interval. Only if the interval has elapsed does it run a memory sync.